**Pairing session: "I can't see what my Claude calls are doing" (C#)**

*Two developers look at a .NET service built on the Anthropic C# SDK.*

**Ines:** I searched the client for a log level and found nothing.

**Tobias:** There is nothing to find. The SDK has no logging option. To log requests, you write a middleware with `Handler.Create()` and set it in `Handlers` at the point where you create the client.

**Ines:** We already run OpenTelemetry. Can the Claude API calls appear in our traces?

**Tobias:** Yes. Add the SDK's sources to the application's tracer provider with `AddSource("com.anthropic.sdk.csharp*")`, and keep the asterisk at the end. After that, the SDK emits a span for each request it sends.

**Ines:** For the bug in front of me, I only want the status code and headers of one call. `client.Messages.Create` gives me a `Message` and that's it.

**Tobias:** The standard methods deserialize into C# classes. Put `WithRawResponse` ahead of the method call, on a client or on a service:

```csharp
var response = await client.WithRawResponse.Messages.Create(parameters);
var statusCode = response.StatusCode;
var headers = response.Headers;
```

**Ines:** One of our diagnostic helpers takes an `HttpResponseMessage`. Do I have to rebuild one from those pieces?

**Tobias:** No, that raw response has a `RawMessage` property, and it holds the `HttpResponseMessage`. Pass `response.RawMessage` to the helper.